**Q: Containers get stopped mid-session in our setup. What should a Python sandbox entrypoint do about signals if memory stores are mounted?**

Run the worker as a task and cancel it on shutdown. In a self-hosted Claude Managed Agents (beta) sandbox, cancellation lets the Python SDK's `EnvironmentWorker` upload changed memory files and remove the memory store directories before it exits:

```python
task = asyncio.create_task(worker.handle_item())
loop = asyncio.get_running_loop()
for signum in (signal.SIGINT, signal.SIGTERM):
    loop.add_signal_handler(signum, task.cancel)
with contextlib.suppress(asyncio.CancelledError):
    await task
```

`worker` is your `EnvironmentWorker` instance, and the snippet needs `asyncio`, `contextlib`, and `signal` imported. Either signal cancels the task, and `contextlib.suppress` absorbs the resulting `asyncio.CancelledError` when the task is awaited.